**The small extra request after a Claude Code reply**

After Claude finishes responding, Claude Code may make one more brief call to the session's model. The call is largely cache reads against the conversation's existing prompt cache, with only a handful of output tokens, and it is omitted whenever the account is near or at its usage limit. Its purpose is to propose what you might type next. The feature responsible is prompt suggestions, and disabling it ends these calls.